`system` and the tool list stay unchanged when an application sends an on-demand compaction request, the Claude API beta call (`compact-2026-09-04`) that returns a summary block. Whatever system prompt and tools the ordinary turns use belong on this request as well. On a model with preserved thinking, a difference invalidates the thinking in any turns the application keeps. This Python call reuses the conversation's `SYSTEM` constant, with `client` as an `anthropic.Anthropic()` instance and `history` as the message list:

```python
SYSTEM = "You help design a recipe app's data model. Keep answers short."

summary = client.beta.messages.create(
    model="claude-opus-5-6",
    max_tokens=16000,
    system=SYSTEM,
    betas=["compact-2026-09-04"],
    messages=history,
    compaction={"type": "summarize"},
)
```